**Diagnosing a Zoom Team Chat bot that stays quiet**

When a Zoom Team Chat bot's messages aren't sending, the first values to verify are its Bot JID (an identifier shaped like `v1abc123xyz@xmpp.zoom.us`) and its Account ID. A bot that doesn't respond calls for a different pair of checks: whether ngrok is running to expose the local server, and whether the URL is right. Both recommendations come from the troubleshooting table in the chatbot setup example of the Zoom plugin, a partner-built plugin in Anthropic's knowledge-work-plugins repository.